**Q: Once my accounts are linked, what does the Personal Finance page in Claude show me, and do I have to be on that page to ask things?**

The page is made of widgets covering spending, cash flow, accounts, subscriptions, upcoming bills, and short insights written by Claude. The layout is yours to change: widgets can be added, edited, removed, and reordered.

You don't have to stay on the page to ask questions. There are three routes: type a question on the Personal Finance page, pick one of the suggested questions, or ask in a regular chat. Something like "Where did my money go last month?" or "Which subscriptions am I paying for?" works. Personal Finance is in beta, for Pro, Max, and Ultra plans in the US only.